# Code review: serving `/server-card` for a remote MCP server

The change publishes a Server Card, the JSON description of a remote MCP server, for `https://example.com/mcp`. Requests to `/mcp/server-card` redirect to a second origin, which answers with these headers:

```http
Content-Type: application/mcp-server-card+json
Cache-Control: public, max-age=60
```

The comments below reflect what the MCP Inspector web client (2.21.0 or later) will report.

**Redirect.** The Inspector badges an `extensionsInfo` entry **Trusted** only if the card came over HTTPS from the remote URL's own origin with no cross-origin redirect. Only trusted entries get used, for instance when the Events webhook receiver uses signing keys. Serve the card from `example.com` directly.

**Caching.** The hosting checks' **Caching** group expects `Cache-Control` to be `public, max-age=3600`, so `60` draws a warning. It also looks for an `ETag` and for a `304` when revalidating with `If-None-Match`. Please add both.

**Staleness while testing.** The Inspector caches a card in memory for its `max-age` and never polls. In **Connection Info → Server Card**, **Refresh** revalidates it using `If-None-Match`, and **Card JSON** shows the raw card for confirmation.

**CORS.** Verify it in the web client. The backend probes see all headers and can say exactly which is missing, but CORS is enforced only by a browser, which makes the browser probe the ground truth.

**Consistency.** Run the checks while connected, because the **Consistency** group, which reports differences from the live connection, is skipped otherwise. Keep `supportedProtocolVersions` accurate: on a modern-era connection it is compared with `supportedVersions` from `server/discover`, and on a legacy-era connection with the negotiated version.